**Q: Hi! We're about to move a batch of people from Chat seats to Chat + Claude Code seats. Our Enterprise org has the HIPAA configuration applied, and they've been using Cowork in the desktop app. Anything I should warn them about first?**

Yes. Before you give members access to Claude Code, ask them to copy any work they need out of their Cowork task folders, which hold each task's transcript, uploaded files, and outputs. Moving someone from a **Chat** seat to a **Chat + Claude Code** seat counts as giving that access.

Afterwards, their computers can permanently delete Cowork (local mode) tasks that have been inactive for longer than `cleanupPeriodDays`, which is 30 days by default. The task folders are in `local-agent-mode-sessions`, inside the Claude Desktop data folder.